A bike-share company's repair-scheduling agent runs on self-hosted Claude Managed Agents. Its database connection string (the setting that tells the server how to reach PostgreSQL) contains a user and a database name but no machine address. The developer wants to know whether that will survive the next upgrade.

It will only if the address is supplied somewhere the server looks. Whichever release you upgrade from, the server starts only when it can find a host, and three places count:

- the connection string itself
- the string's PostgreSQL service file
- the `PGHOST` variable

One of them is enough. If neither the service file nor `PGHOST` names the host, the developer has to add it to the string. She should check every connection string in the database settings this way while the old release is still running, and edit only the new release's files.